Microsoft Foundry (hosted on Anthropic) shares its task budget model support with Claude Models on Google Cloud, both Anthropic managed and Google managed. On all three, the Messages API beta for advisory agentic-loop token totals covers 14 models: Claude Fable 5.2, 5.1 and 5; Claude Mythos 5.2, 5.1 and 5; Claude Opus 5.6, 5.5, 5, 4.8 and 4.7; Claude Sonnet 5.6 and 5.5; and Claude Haiku 5.5. Compared with the Claude API, only Claude Mythos Preview is absent.